Power Digital had been a Snowflake customer for five years when it expanded its Snowflake commitment through Claude Marketplace in 2026. Because the spend came from an already approved budget, the marketing agency's teams could scale their Snowflake usage quickly. John Saunders, Senior Vice President, Innovation at Power Digital, said the company manages hundreds of tools. He added: "By the time we asked, the contract was already being drawn up."